**I've been burned by mistyped prices before. Doesn't Claude for Manufacturing just copy numbers from the supplier PDFs into its comparison table?**

It is told not to. Step 12 of the `supplier-quote-request` skill, "Compare, in code", requires every figure in the bid comparison to be computed by code over the bid records and printed from the result. The comparison includes a figures block as specified in `shared/computed-figures.md`, and no price is retyped from a PDF into the table. The skill also treats the comparison as internal. It never goes inside any SENDABLE block, which is the marked section that holds a supplier email drafted for the buyer to send.